Connectors are how Claude, in Claude Cowork, reaches into the apps where a person's work already happens. These include email, calendar, team messaging tools, CRM systems and cloud storage. Each connector is set up once. After that, the user can switch it on or off for a given task from the + menu in the message box, keeping on the ones that task needs.